**Page size for external keys**

*Claude API, external keys list. Only getting 20 back per call. Can I raise that?*

You can, up to 100. The List External Keys endpoint (`GET /v1/organizations/external_keys`) takes an optional `limit` query parameter that controls how many results come back on each page. When you leave it out, the value is 20, which is what you're seeing. The allowed range runs from 1 to 100.

```bash
curl "https://api.anthropic.com/v1/organizations/external_keys?limit=100" \
    -H 'anthropic-version: 2026-10-21' \
    -H "Authorization: Bearer $ANTHROPIC_API_KEY"
```

If your organization has more than 100 external key configs, fetch the rest by passing the response's `next_page` cursor as `page`.